An operations lead at a small logistics firm is deciding whether staff may let Claude manage their hosted apps. Her worry is that a junior colleague, chatting with Claude, might alter something they were never meant to touch.

The Claude marketplace listing for the Nimbus Land plugin addresses this. It states that every call is checked against two things: the access the user approved and that user's role in their organization. The listing also separates tools by effect. Read-only tools are marked as such, while tools that change things ask first. Under those rules, a colleague's request has to pass both checks, and a change to an app comes with a prompt before it happens.